**Do I need a particular Claude model to get citations from my own RAG results?**

*I'm building a RAG app on the Claude API and want answers attributed to my documents. Is that limited to the biggest models?*

No. The feature you want is search result content blocks, which have the type `search_result`, and they are available on every Claude model. Each block carries a `source`, a `title` and an array of text blocks, and with citations enabled Claude cites that content using the source and title you supplied. Since support covers all models, including `claude-haiku-4-5-20251001`, `claude-sonnet-4-6` and `claude-opus-4-8`, you can choose a model on other grounds. Citations are off by default for search results in the Messages API, so set `"citations": {"enabled": true}` on the blocks.